**Hosting an agent whose work never stops arriving**

Some agents built on the Claude Agent SDK face ongoing work: a Slack chat bot sees continuous traffic, an email agent triages and answers mail as it comes in, and a site builder serves each user an editable site through container ports. These agents act autonomously, serve content, or process high-volume message streams, so they fit container instances that persist instead of being destroyed after each task. Often several SDK processes share one such container. This hosting arrangement is called the long-running session pattern.